**For a Claude Tag Slack channel in Terraform, how do I tell where the model and reply mode values are coming from?**

Read the `sources` attribute of the `anthropic_beta_claude_tag_slack_channel` data source in the Anthropic Terraform provider, which is in public beta. That data source describes a Slack channel set up for Claude Tag. Its read-only `sources.model` and `sources.reply_mode` attributes name the settings level that supplied the `model` and `reply_mode` values in `settings`. Each has six nested attributes, one per level: `default`, `slack_channel`, `slack_default`, `slack_grid_channel`, `slack_parent_channel` and `slack_workspace`. Setting `include_inherited` to `true` makes `settings` hold what applies in the channel once the levels above it are taken into account.